The digest in the speed-to-lead skill, from Anthropic's Small Business plugin, is meant to lead with two times. The median time to draft serves, in the skill's view, as proof that it works overnight. The oldest draft's waiting time nudges the owner to approve the batch of drafted replies and is the number that keeps response time honest. A made-up example header:

```
7 inquiries · median time to draft 4 minutes · oldest draft waiting 6 h 40 m
```